Guided mode in the multi-agent-swarm plugin's launch command is a loop that runs once per agent, from 1 to the agent count the user chose earlier. On each pass Claude is told to ask four questions with the AskUserQuestion tool. The first is the agent name, with suggestions such as auth-agent, api-agent, ui-agent and db-agent. The second is the task type: Authentication, API Endpoints, UI Components, Database, Testing or Documentation. Dependencies come third, and the PR's base branch (main, staging or develop) comes fourth. Anthropic's plugin-dev plugin shows this Claude Code command in its command-development skill.